# Questions about Microsoft Foundry and compaction with preserved thinking

Compaction replaces older messages with a summary that the API writes. On Claude models with preserved thinking, the thinking blocks in the turns kept after that summary can stay valid. The feature is in beta and runs through the Messages API. Microsoft Foundry offers it under two hosting arrangements, and their model lists differ.

**Which models work on Microsoft Foundry (hosted on Anthropic)?**
Nine: Claude Fable 5.2, Claude Mythos 5.2, Claude Fable 5.1, Claude Mythos 5.1, Claude Opus 5.6, Claude Opus 5.5, Claude Sonnet 5.6, Claude Sonnet 5.5 and Claude Haiku 5.5. Claude Models on Google Cloud (Google managed) and the Claude API support this identical set.

**And on Microsoft Foundry (hosted on Azure)?**
Four: Claude Opus 5.5, Claude Sonnet 5.6, Claude Sonnet 5.5 and Claude Haiku 5.5. Both Fable models, both Mythos models and Claude Opus 5.6 are missing from the Azure-hosted list.

**Can a Claude Mythos conversation use it on Foundry?**
Only on the Anthropic-hosted side. Claude Mythos 5.2 and Claude Mythos 5.1 have the beta in three places: the Claude API, Claude Models on Google Cloud (Google managed) and Microsoft Foundry (hosted on Anthropic). The Azure-hosted option doesn't list them, and neither do Amazon Bedrock or Claude Platform on AWS.

**Is there a model that avoids the hosting question altogether?**
Three do. Claude Opus 5.5, Claude Sonnet 5.5 and Claude Haiku 5.5 support the beta under both Foundry arrangements, and also on the Claude API, Claude Models on Google Cloud (Google managed), Amazon Bedrock and Claude Platform on AWS.

**What about Claude Sonnet 5.6?**
It is listed for both Foundry arrangements, but Amazon Bedrock leaves it out, so it doesn't belong to the group that works everywhere.